Half the developers on a game studio's team say Claude fails on every turn, with errors about credentials or unavailable models, while the other half have no trouble. The support lead notices that the failing group all use Auto mode. The studio runs Claude Desktop on third-party (3P) with an LLM gateway.

A quick test is to start a new Code session in **Manual** mode. If it works while every Auto mode turn fails, the gateway, or the provider behind it, is rejecting the requests that ask for the provider's Auto mode review. The built-in safety check doesn't take over after such errors, so the turn fails. The cause is easy to miss because messages such as `Credentials rejected`, `Model isn’t available` and `Server error` name neither Auto mode nor **Server-side Auto mode checks**. The lasting fix is a gateway that meets the review's requirements.